An analyst's monthly tally of removed Claude Code agents comes out far too high. He adds up the `ccr_agent_deleted` activities from the Claude API's compliance activity feed (`GET /v1/compliance/activities`), then adds the length of each `cascaded_agent_ids` list, which names Slack channel agents deleted along with their workspace's agent.

Each listed agent normally also has its own deletion event, with `cascaded_from_agent_id` set to the parent agent and possibly a later date. On those events `cascaded_agent_ids` is always empty and `cascaded_agent_ids_truncated` is always false. Counting events alone falls short, because earlier deletions may have no such events and others may lack some. The fix is to count distinct IDs across both fields:

```python
deleted = set()
for a in deletion_activities:
    deleted.add(a["agent_id"])
    deleted.update(a.get("cascaded_agent_ids", []))
print(len(deleted))
```

Each list is capped at 100 entries, so a truncated one doesn't name every agent.